# Design Note: Who Owns What in the MCP Inspector

The MCP Inspector, the reference tool for testing and debugging Model Context Protocol servers, ships three clients (Web, CLI and TUI) behind one binary in the package `@modelcontextprotocol/inspector`. Its behavior is easiest to predict when each concern is traced to the layer that owns it.

| Layer | Owns |
| - | - |
| Launcher (`mcp-inspector`) | The mode flag and `-h` / `--help` |
| Client | `--catalog`, `--config`, `--server-url`, `--transport`, `--method`, the OAuth flags |
| Shared core | How a connection behaves |

**Connections are uniform.** All three clients are built on the same core. They use the same transports, the same configuration files and the same OAuth state on disk, and they negotiate the protocol era (legacy or modern 2026-07-28) in the same way. A developer who moves from the browser to the terminal gets identical connection behavior.

**Flags are not uniform.** Each client defines its own flags, and the three sets do not fully match. A flag accepted by one client should not be assumed to exist in another.

**Help follows ownership.** When a mode flag is present, the help flag passes through to the chosen client, so this prints the CLI's complete flag reference:

```bash
mcp-inspector --cli --help
```

When no mode flag is present, the launcher keeps the request. It prints its own help and exits wherever `-h` or `--help` appears, including after a server command. To learn a particular client's flags, a developer therefore names the mode first and asks for help second.